**Opus 4 and Opus 4.1 removal from Claude Code**

Opus 4 and Opus 4.1 were removed from Claude Code on the first-party API in version 2.1.68, dated March 4, 2026. Users who had pinned either of those two models did not have to pick a replacement themselves, because Claude Code moved them to Opus 4.6 automatically. The removal was stated for the first-party API specifically.